A newly hired administrator at a property management firm has inherited a Zoho CRM account that someone else set up. Hana needs to learn how it is arranged, and she has also been asked to add one new place to store a building's move-in date.

The Zoho CRM MCP server in the Claude marketplace, a set of tools that can be added to Claude, includes a group aimed at account structure. Get_Organization covers the organization. Get_Modules and Get_Module cover modules, in a plural and a singular form. Get_Fields covers fields, while Get_Layouts and Get_Layout cover layouts.

For the new data point, the relevant tool is Create_Field. Among these seven structure tools, six are named as Get operations and Create_Field is the one that adds something.